Finding an approved answer inside Claude, drawn from content a team already trusts, is one of the things the Loopio plugin is meant to make easy. Loopio, which describes itself as an AI-powered RFP (request for proposal) and proposal response platform, makes this claim in its Claude Marketplace listing. The listing's wording is "Easily find approved answers using content your team already trusts," and the label it puts on the capability is "Effortless Evaluations."